Accessibility trees, page text, and console or network entries all use tokens when they are handed back to Claude during a browsing task. So do screenshots and zoom images, which are charged as image input. None of this is included in the toolset definition overhead, so an estimate based on that overhead alone will run low. The text examples come from the browser use tool, and the computer use tool likewise consumes tokens for its images and execution results.